**My call to replace our organization's IP allowlist came back with a 403 and `ip_allowlist_changes_disabled`. Does that mean we can't edit the list ourselves?**

Yes, that is what it means. In the Claude API's beta organization IP Allowlist API, the Replace IP Allowlist endpoint (`POST /v1/organizations/ip_allowlist`) answers with HTTP status 403 and `error_code: "ip_allowlist_changes_disabled"` when the organization's allowlist is one that Anthropic sets. For such an organization, Anthropic support is the only party that can change the list. If you need ranges added or removed, ask Anthropic support to make the change.